Another install of an existing Claude Enterprise MCP tunnel reuses that tunnel. The Owner opens the tunnel's page in claude.ai in place of creating a tunnel, and names the new connect token for this install. A different procedure, Add a host, applies if all that is needed is one more host beside a running Docker Compose install. Add a host copies the first host's files.